**Q: We've got a memory store in Claude Managed Agents on Amazon Bedrock that I'd like to archive. Do I do that through the delete call somehow?**

Archiving does not go through the delete call; it has an endpoint of its own. The beta Amazon Bedrock Memory Stores API archives a memory store with a POST to the store's path followed by `/archive`. Deletion is a different request, a DELETE sent to the store's path with no suffix:

```
POST   /anthropic/v1/memory_stores/{memory_store_id}/archive
DELETE /anthropic/v1/memory_stores/{memory_store_id}
```

Use the first request to archive the store and the second to delete it, substituting the store's identifier for `{memory_store_id}` in either case.